"Where do I tell it my monitor size?" asks an engineer at a print shop whose agent queues jobs in a desktop layout program. She shrinks every capture before sending it, and now the clicks land above and to the left of the buttons.

There is no such setting. The computer use toolset on the Claude API (`computer_toolset_20260801`) takes no display dimensions. Claude Opus 5.5, the model she uses, gives coordinates in the pixel space of the full-display screenshots it was sent, so her smaller image yields smaller numbers.

When a screen exceeds the model's image limit, the application does three things: it resizes each screenshot before returning it, remembers the scale factor, and converts Claude's coordinates back to screen space. With a factor of 0.5, a click at (400, 250) belongs at (800, 500) on her screen. No other configuration is required.